Separating a song's vocals from its instrumental, or breaking the track into six stems, is the job of a Claude marketplace plugin from MegaScenes. The song comes from the person's own MegaScenes library, and the two-way split returns one instrumental file and one vocal file. MegaScenes calls this plugin Vocal Remover.